On a destructive question in Claude Code, such as running `/clear` from an agent's view, No is where the PgUp and Home keys land, a change made in version 2.1.332. In the same version, sending a report by itself and sending it together with the transcript became separate rows beneath "Not now", the option on which terminal drafts open for the `/feedback` command.